The k12-check-for-understanding skill, in Anthropic's GitHub repository anthropics/k12-teacher-skills, builds short formative math checks and includes a verification reference, `references/verification.md`. Claude is told to read it in full at Step 6, once the student handout and the teacher guide are both written and before the teacher sees either. The reference defines two tests, Gate A and Gate B, which run on every item. A failing item is fixed and the files are rewritten ahead of delivery. The teacher is not told about the checking: no narration and no "I checked and found…".